Two copies of a veterinary clinic's appointment agent run the same code, yet only the older deployment once booked a visit from a turn that had hit its token limit. The lockfiles differ.

Version 0.121.0 of `@anthropic-ai/sdk` divides the behavior of the beta TypeScript tool runner. Earlier releases execute a turn's tools even when that turn stopped on `max_tokens` with a `tool_use` block, on `refusal`, or on `schema_enforcement_failed`. Starting with 0.121.0, the runner also resumes a `pause_turn` stop by itself. Reading `stop_reason` after each turn stops such tools from running:

```typescript
const message = await messageStream.finalMessage();
const hasToolUse = message.content.some((b) => b.type === "tool_use");
if (message.stop_reason === "refusal") break;
if (hasToolUse && message.stop_reason === "end_turn") break;
if (hasToolUse && message.stop_reason !== "tool_use" && message.stop_reason !== "pause_turn") {
  throw new Error(`tool input cut off by ${message.stop_reason}`);
}
if ((message.stop_reason as string) === "schema_enforcement_failed") {
  throw new Error("output never matched the schema");
}
```

These errors should not be retried.